The `name` field is required metadata in the YAML frontmatter at the start of skill.md, the core file of a Claude skill. It holds a human-friendly name for the skill and allows at most 64 characters. A skill that carries a company's visual standards could use this value:

```yaml
name: Brand Guidelines
```

The other required frontmatter field is `description`.